**Forum thread: "Can one session skip my agent's MCP servers?"**

**Question.** My Claude Managed Agents agent has two MCP servers, some skills and several other tools. For one debugging session I want MCP gone. Sending `agent_with_overrides` with `"mcp_servers": []` returns 400. Adding `"tools": []` also returns 400. What combination works?

**Accepted answer.** Two separate rules are rejecting those requests.

The first request omitted `tools`, and an omitted field is inherited from the agent version being referenced. The session's effective tools therefore still held `mcp_toolset` entries, the tool entries that refer to the agent's MCP servers. Clearing `mcp_servers` is refused while such an entry remains.

The second request removed too much. Skills require the `read` tool, so clearing `tools` fails whenever the effective `skills` list is non-empty, whether those skills were inherited (as here) or passed in the override.

The working request sends a trimmed `tools` list together with the cleared servers. In the Python SDK:

```python
session = client.beta.sessions.create(
    agent={
        "type": "agent_with_overrides",
        "id": agent.id,
        "tools": tools_without_mcp,  # agent's tools minus mcp_toolset entries
        "mcp_servers": [],
    },
    environment_id=environment_id,
)
```

Build `tools_without_mcp` as the complete set for the session. A supplied value replaces the agent's list outright, so any tool missing from it is unavailable in that session. The model, system prompt and skills are not mentioned in the request and carry over unchanged.

**Follow-up.** To run with no tools at all, clear `skills` in the same override so that its effective value is empty.